**Reading JSON and text resources correctly**

Read-only data that a server exposes through the Model Context Protocol (MCP) can be JSON content or text content. A client in an application that connects Claude to data sources has to deal with each format appropriately when it reads a resource. What the developer must implement in the MCP client for this purpose is proper MIME type handling covering those two formats.